**How do I format the `anthropic_cookbook` value, and will something warn me if I get it wrong?**

Nothing will warn you, so it's worth getting right. In the Claude Cookbooks, the `anthropic_cookbook` metadata on a Managed Agent attributes it to the notebook that created it. Its value is `claude-cookbooks/` followed by the notebook filename in kebab-case, meaning words joined with hyphens. A notebook named `data_analyst_agent.ipynb` becomes `data-analyst-agent`:

```python
metadata={"anthropic_cookbook": "claude-cookbooks/data-analyst-agent"}
```

Use lowercase letters, digits and hyphens only. The CONTRIBUTING.md of anthropics/claude-cookbooks warns that a value in any other shape is ignored for attribution and produces no error, so leaving in an underscore or a capital letter silently loses the attribution.